# Comparing message types in the Hardware Buddy BLE Protocol

The Claude desktop apps and a Bluetooth LE device exchange several kinds of JSON message under the Hardware Buddy BLE Protocol (anthropics/claude-desktop-buddy repository). They differ in sender, timing and purpose.

| Message | Sender | When | Purpose |
| --- | --- | --- | --- |
| Heartbeat snapshot | Desktop | On any change, plus a keepalive every 10 seconds | Reports session state |
| `{ "time": [1775731234, -25200] }` | Desktop | Once, on connect | Epoch seconds and timezone offset in seconds |
| `{"cmd":"owner","name":"Felix"}` | Desktop | Once, on connect | Sets the owner name, the user's first name from their account |
| `{"cmd":"name","name":"Clawd"}` | Desktop | As a command | Sets the device display name |
| `{"cmd":"unpair"}` | Desktop | As a command | Erases stored BLE bonds |
| `{"cmd":"status"}` | Desktop | Polled | Requests a status response |
| `{"cmd":"permission",...}` | Device | When a snapshot contains `prompt` | Approves or rejects a tool call |

Acknowledgement depends on the `cmd` field. Every desktop message that has one expects a matching ack:

```json
{ "ack": "<same as cmd>", "ok": true, "n": 0 }
```

A device that could not carry out the command sets `ok:false` and may add `error:"..."`. The `n` value is a generic counter, for example bytes written in chunk acks, and is 0 otherwise. The name, owner and unpair commands get short replies such as `{"ack":"name","ok":true}`.

The permission message uses `cmd` in the opposite direction. A snapshot includes `prompt` (`id`, `tool`, `hint`) only when a decision is needed, and the device can reply with the exact `prompt.id` and a `decision` of `"once"` to approve or `"deny"` to reject. The desktop passes it to the session manager.

Snapshots also indicate link health: roughly 30 seconds without one means the device should consider the connection dead.